**My repo only has an AGENTS.md file. I've been told Claude Code ignores it and I need to create a CLAUDE.md. True?**

That's out of date. Claude Code 2.1.277 added AGENTS.md support: when a project has no CLAUDE.md, Claude Code reads AGENTS.md instead. A repository like yours, with AGENTS.md and no CLAUDE.md, is exactly the case the feature covers. The behavior is described as depending on CLAUDE.md being absent from the project. If you want to change it, open `/config` and look under "Project instructions", which is where the setting lives.